# Questions and answers: investigating a slow or costly Managed Agents session

These answers apply to Claude Managed Agents (beta) and to the Inspector, the side panel of the session viewer in the Claude Console.

**Which tool is slow?**
The Tools tab gives a median duration for the tools configured on the session's agents, next to how many calls were made and how many failed. Choosing a tool lists its calls, and from any of them you can jump to that point in the transcript.

**Which thread is expensive?**
Status, context size and cost are listed for every thread on the Threads tab. Select one for further details, such as the agent, the model, context usage and cost.

**What did the agent have to work with?**
Resources is the tab for that. Mounted files, repositories and memory stores appear at their paths in the container, and the skills attached to the session's agents are listed too.

**Did this session alter a memory store or produce files?**
The Resources tab answers both. For each store it shows the memories and the changes made by this session, and it lists whatever the agent wrote to `/mnt/session/outputs`.

**Does the spacing of turns affect cost?**
It can. Prompt cache entries have a default TTL (time to live) of 5 minutes, and back-to-back turns inside that period benefit from cache reads, which cost less per token. The session's `usage.cache_read_input_tokens` shows how many tokens came from the cache. No single price applies to cache reads, because it differs from model to model.